Hotel housekeeping requests become JSON tasks through Claude Haiku 4.5, and an optional `notes` field, listed first in the schema, sometimes vanishes. The developer checks Structured outputs schema rules for how fields are ordered and how schemas compile, but the explanation doesn't match what she sees.

There, the order of properties under Property ordering and the Schema compilation part describe only models later than Claude 5.5. Just the 429 error applies to all models. On Claude Mythos Preview and models numbered 5.5 or lower, Claude writes properties in the order the schema lists them, may skip an optional one, and can't return to it after writing a later one. She can list `notes` after the required properties, or make every property required and allow `null`. For compilation, these models build a grammar on a schema's first use and cache it for 24 hours from last use.